**Thought beta headers were just for new model tricks**

*Been on the Claude API a while. In my head beta headers unlock model capabilities, so why would webhooks, which are plumbing, need one?*

Their scope is wider than that. A beta header gives you access to two kinds of things before they become part of the standard Claude API: new model capabilities and experimental features. Webhooks in Claude Managed Agents, which tell your endpoint about major state changes, are still a beta feature on every model, so a header applies to them. The value is `managed-agents-2026-04-01`, and it is the sole required beta header listed for webhooks on the Claude API and Claude Platform on AWS.